Request ID collisions on a remote MCP server are prevented, and the server kept stateless, by creating a fresh transport inside the route handler for every request. Anthropic's mcp-builder skill shows this in its Node/TypeScript guide, which covers existing projects on v1 of the TypeScript SDK. An Express app parses bodies with `express.json()`, and its `POST /mcp` handler passes `sessionIdGenerator: undefined` and `enableJsonResponse: true` to a new `StreamableHTTPServerTransport` from `@modelcontextprotocol/sdk/server/streamableHttp.js`.

```typescript
// inside app.post('/mcp', async (req, res) => { ... })
// Create new transport for each request (stateless, prevents request ID collisions)
const transport = new StreamableHTTPServerTransport({
  sessionIdGenerator: undefined,
  enableJsonResponse: true
});
```